**Docker Compose MCP tunnel, Claude Enterprise, correcting a wrong tunnel ID. Where does the replacement connect token go, and how do I know it was written?**

It goes in `data/connect-token`. Run the following from the install's deployment directory and enter the token when prompted:

```bash
(
  sudo -v && printf 'Connect token: ' && read -rs TOKEN; echo
  [ -n "$TOKEN" ] && printf %s "$TOKEN" |
    sudo install -m 0400 -o 65532 -g 65532 /dev/stdin data/connect-token &&
    sudo ls -l data/connect-token
)
```

The `install` command writes the file with mode `0400`, with owner and group both set to `65532`. The closing `ls -l` is your check: the listing should show the current time and a size above zero. On an added host, hold off until a later step of the correction calls for this.